Someone who no longer wants the session survey in Claude Code can turn it off from a settings file. This differs from how usage metrics and error reports are switched off, which takes environment variables set in the shell or in the `env` key. For the survey, the settings key to use is `feedbackSurveyRate`.